To clear a finished Cowork project out of your list while leaving the files in its attached folders in place on disk, you can use one command. Be aware that the project's name, instructions, links, and memory are deleted along the way, unless your organization runs Claude Desktop with its own model provider. In the sidebar, open the menu for that project and pick **Archive**.